**An absent field versus a null budget after a session update**

After a Claude Managed Agents session is updated, a client may notice that the resulting event lacks most of the session's fields. That is by design, since the event lists only what the update changed and is sent when one or more fields changed. No mention of the budget means that the budget stayed as it was, while `budget: null` means that it was removed. The event that follows these rules is `session.updated`.